**Q: I'm new to this. Can Claude post to my social accounts through Windsor.ai, and can it deal with comments?**

It can publish to several networks. The Windsor.ai plugin listing says that on Instagram the plugin publishes image, carousel, video and story posts, and it can reply to, hide or delete comments. For Facebook Pages, LinkedIn Pages and Threads, the listed action is publishing posts. Comment handling appears in the listing only under Instagram. Whichever network is involved, the listing states that Claude asks the user to confirm each change before it runs.